Before she adds a hotel search to Claude, a retired teacher planning a trip with her sister wants to know what she would get back. A bare list of hotel names would not help, since the two of them choose by looking at pictures and comparing costs.

The trivago MCP server, available through the Trivago listing in the Claude marketplace, returns more than names. Using the details a user provides, such as travel dates and location, it returns tailored hotel options. These come with prices from multiple booking sites, photos, key accommodation details and links to learn more. For the sisters, supplying their dates and destination would bring back options that they can judge by price and by appearance, with links to follow for any hotel that interests them.